**Mod elements above the question dialog**

The area above the question dialog in Claude Code has a row limit for the elements that mods draw there. All mods' elements together may take 12 rows in the terminal, and 48 rows in the Desktop app or the VS Code extension. Rows are counted at a 40-column width. Over the limit, the dialog still appears, but without your elements.